**The special situation screen in idea-generation**

The special situation screen is one of the screens in the idea-generation skill of Anthropic's anthropics/financial-services repository. It covers five kinds of company: recent IPOs (initial public offerings) or SPACs (special purpose acquisition companies) with lockup expirations, spin-offs from the last 12 months, companies emerging from restructuring, companies with activist involvement, and underperforming companies where management has changed.